**Since moving to Claude Platform on AWS I see an `x-amzn-requestid` header. Did that replace the usual Claude request ID?**

It's an addition, and nothing was replaced. Responses from Claude Platform on AWS, the Anthropic-operated offering on AWS, carry two request IDs. One is the standard `request-id` header, the globally unique identifier for the request, with a value such as `req_018EeWyXxfu5pfWkrYcMdjWG`. The other is `x-amzn-requestid`, an AWS request ID that this platform adds alongside the standard header. Code that already reads `request-id` still finds it there. If you capture IDs for troubleshooting, expect both headers on this platform and keep them as separate values.